Twenty to fifty cases is the amount to read closely when a Claude API eval has too many to read in full. The selection rule depends on the data: stratify across `tags[0]` if it exists, and otherwise pick uniformly at random. Every selected case goes through the per-case checks, such as whether two independent domain experts would agree on pass versus fail. This sampled review is Tier 2 of the case-set audit.